# Porting Notes: Moving a Plugins API Script Out of Python

This Python script lists the organization-owned plugins of a Claude Enterprise organization through the Plugins API, reading an Enterprise Admin API key from `ANTHROPIC_API_KEY`:

```python
client = anthropic.Anthropic()

plugins = client.organization.plugins.list(owner_type="organization", limit=20)

for plugin in plugins:
    print(f"{plugin.id}: {plugin.name}")
```

Two names change with the target language:

| Language | Entry point | Page size |
| --- | --- | --- |
| Python | `client.organization` | `limit` |
| C#, Go | `client.Organization` | `Limit` |
| Java, Rust | `client.organization()` | `.limit()` |
| PHP | `$client->organization` | `limit` |

For a shell port, the `ant` CLI groups these commands under `ant organization`. The SDKs and the CLI send the `anthropic-version` header themselves, so the port needs no code for it.

Preserve the meaning of the number 20. The loop above fetches additional pages automatically, so an organization with 75 matching plugins prints 75 lines. Wherever the SDK or CLI pages for you, the value controls page size only. A port that should stop after 20 results has to stop on its own.

The HTTP layer underneath is identical in every language: 18 endpoints covering plugins, plugin versions, installation settings, shares, and plugin marketplaces. The script touches the first of five plugin endpoints:

- `GET /v1/organizations/plugins` lists plugins.
- `POST /v1/organizations/plugins` uploads a new plugin.
- `GET /v1/organizations/plugins/{plugin_id}` fetches one plugin.
- `POST /v1/organizations/plugins/{plugin_id}` selects the served version, for a rollback or a promotion.
- `DELETE /v1/organizations/plugins/{plugin_id}` deletes a plugin.